**Q: What is `schema_enforcement_failed`? Our Claude Sonnet 5.6 service logs it on the Claude API, but the Bedrock deployment throws errors instead.**

It is a `stop_reason`. When output from Claude Sonnet 5.6 or Claude Opus 5.6 never matches the schema you supplied, the response is an HTTP 200 with `stop_reason: "schema_enforcement_failed"`. Amazon Bedrock reports the same situation as a 400, so code serving both platforms has to handle each form.

A separate schema problem also produces a 400 on these two models: a structured-output or strict-tool schema containing a keyword that isn't part of JSON Schema, with `nullable` as one example. That error concerns the schema you sent, so remove the nonstandard keyword.